**What comes back from a file metadata request**

After a successful GET request to `/v1/files/{file_id}` on the Claude API, the response body holds one object that describes the requested file. Code that handles this response should expect the type named `BetaFileMetadata`. That is the declared return value of Get File Metadata, one of the beta files endpoints in the Claude API reference, whose example success response carries HTTP status 200.